**Do I have to allow `/mnt/memory/` paths by hand?**

Not if you run `EnvironmentWorker`. In self-hosted Claude Managed Agents (beta), each memory store attached to a session gets a local copy at `/mnt/memory/<store>/`. File tools such as `read` and `grep` reach directories outside the working directory when those directories appear in an allow list. The Python, TypeScript and Go `EnvironmentWorker`, which handles polling, setup and tool runs end to end, adds the store directories for you. The list it fills is `allowed_roots` (TypeScript: `allowedRoots`; Go: `AllowedRoots`).